Marina staff get a one-paragraph harbor bulletin from a Go command-line program. Claude (`anthropic.ModelClaudeOpus5_6`) calls a weather tool and an addition tool first, and only the finished paragraph matters. The developer is unsure what to pass in and how to pull out the words.

In the Go SDK for Claude Platform, the beta tool runner created by `client.Beta.Messages.NewToolRunner` executes the tools and offers `RunToCompletion`. That method takes a context and returns two values, the final message and an error that needs checking. Each content block is then type-asserted to `anthropic.BetaTextBlock`:

```go
ctx := context.Background()
finalMessage, err := runner.RunToCompletion(ctx)
if err != nil {
	log.Fatal(err)
}
for _, block := range finalMessage.Content {
	if textBlock, ok := block.AsAny().(anthropic.BetaTextBlock); ok {
		fmt.Println(textBlock.Text)
	}
}
```

Blocks that aren't text fail the `ok` test and are skipped.